After you pause an agent on a self-hosted Claude Managed Agents server, the console's label for the agent and its labels for the sessions can differ. The agent can read **Pausing…** or **Paused** at a moment when its sessions carry no matching label. What the console can display for those sessions is **Idle**.